**Which secret does MCP Registry publishing need?**

The login method chosen for a GitHub Actions workflow decides which credential must be stored before publishing to the MCP Registry (in preview). Choosing GitHub OIDC means storing nothing extra for the registry. Going with a GitHub Personal Access Token means saving that token in a secret named `MCP_GITHUB_TOKEN`. Opting for DNS authentication means saving an Ed25519 private key under the name `MCP_PRIVATE_KEY`. The OIDC login, which passes no secret, looks like this:

```yaml
- name: Authenticate to MCP Registry
  run: ./mcp-publisher login github-oidc
```